# Pattern: one kickoff function with two exclusive branches for Claude Managed Agents

An application that launches varied jobs on Claude Managed Agents has to respect a rule: a session's work starts with either a `user.message` event or a `user.define_outcome` event, never both. A small TypeScript helper can enforce that by making the two sends mutually exclusive.

```typescript
async function kickoff(sessionId: string, text: string, rubric?: string) {
  if (rubric) {
    await client.beta.sessions.events.send(sessionId, {
      events: [
        {
          type: "user.define_outcome",
          description: text,
          rubric: { type: "text", content: rubric },
        },
      ],
    });
  } else {
    await client.beta.sessions.events.send(sessionId, {
      events: [
        { type: "user.message", content: [{ type: "text", text }] },
      ],
    });
  }
}
```

Both branches use the same SDK method, `client.beta.sessions.events.send`, with the session ID followed by an object holding `events`. Only the event differs.

**Without a rubric.** Calling `kickoff(session.id, "Review the auth module")` sends the text as a `user.message`, wrapped in a `content` array with one `text` block.

**With a rubric.** A rubric is the list of criteria that the harness grades the deliverable against. If `STARTER_RUBRIC` is a string constant of Markdown criteria, `kickoff(session.id, "Write a competitor-pricing report as report.md", STARTER_RUBRIC)` produces an event with that sentence as `description` and `rubric: { type: "text", content: STARTER_RUBRIC }`. Note that the rubric object keeps its string under `content`, whereas a message's text block keeps its string under `text`.

**Which call to make.** Pass a rubric by default whenever the job is one checkable deliverable, for instance an artifact, a report or a PR. The helper omits the optional `max_iterations` field, so its outcomes run with the default of 3; add the field to raise that, up to 20.